An integration built on an older Anthropic tool version keeps working after a newer one ships, because the Claude API leaves older versions available. A change in schema, behavior or supported models produces a new `type` string with a new date, written as a `_YYYYMMDD` suffix, on most Anthropic-provided tools. Since model compatibility depends on both the tool and its version, a program can query the Models API to learn whether a given model takes code execution or web search.